# Briefing: Checklists with Hookify `stop` and `prompt` Rules

Two event types in Anthropic's hookify plugin are illustrated with checklists in the writing-hookify-rules skill. The snippets below show only the matching part of the frontmatter, and a complete rule also needs the required `name` and `enabled` fields.

**Before the agent finishes.** A `stop` rule matches when the agent wants to stop. The skill recommends it for reminders about required steps, completion checklists and process enforcement.

```markdown
---
event: stop
pattern: .*
---

Before stopping, verify:
- [ ] Tests were run
- [ ] Build succeeded
- [ ] Documentation updated
```

**When the user submits a prompt.** A `prompt` rule, which the skill marks as advanced, matches the content of what the user wrote.

```markdown
---
event: prompt
conditions:
  - field: user_prompt
    operator: contains
    pattern: deploy to production
---

Production deployment checklist:
- [ ] Tests passing?
- [ ] Reviewed by team?
- [ ] Monitoring ready?
```

The `field` in a condition names the text to check, and it varies by event. This prompt rule inspects `user_prompt`. A bash rule would inspect `command`, and a file rule would choose among `file_path`, `new_text`, `old_text` and `content`.

**What happens on a match.** Neither example sets the optional `action` field, so both default to `warn`, which shows the message while allowing the operation. The other value, `block`, has a different effect depending on the event: it prevents the operation for PreToolUse, and it stops the session for Stop events.